# Decision Guide: Should a Claude API Agent Use Compaction?

Compaction is the Claude API's `compact_20260112` context edit, available with the beta `compact-2026-01-12`. It summarizes older conversation once a token trigger (minimum 50K) is crossed. Four questions help to settle whether a workload needs it.

**Could the run outgrow its context window?** On smaller windows the limit is a hard stop, and an unmanaged agent is cut off in the middle of its task. Compaction is built for this case.

**Does the run fit, but only by carrying a very large context?** Such an agent can complete its work, yet every turn pays to process everything gathered so far. Context rot, the loss of recall accuracy as tokens pile up, also applies. Compaction covers this second failure mode as well as the hard limit.

**Does the final output depend on exact, minor values?** Summaries lose verbatim detail. The Claude Cookbook probed one in its tutorial of March 20, 2026: 3 of 3 high-level facts central to the task survived, while 0 of 3 obscure specifics did. The lost items were appendix table values from files the agent had already read. When the bloat is mostly tool output that can be fetched again, tool-result clearing, which drops old results while keeping the record of the call, is cheaper and lossless because the agent can call the tool again. Compaction fits dialogue and reasoning that cannot be re-fetched.

**Is turn count tightly limited?** A compacted run can need more turns. In the same demo, the agent with compaction took 7 turns against the baseline's 5. Once the summary had replaced its history, it issued two additional `search_files` calls and then gave its final answer.